# Decision guide: should an Amazon Bedrock deployment of Claude Desktop set `inferenceModels`?

This guide is for administrators of third-party (3P) Claude Desktop deployments that use Amazon Bedrock. It covers the defaults that v19.39161.7 introduced on 2026-12-21. `inferenceModels` is the setting that lists the models you choose for the deployment.

**Your people are in the US and sign in with AWS.** With `inferenceModels` unset, the release changed new Bedrock sessions to start on Claude Opus 5.6. Leave the setting alone if that suits you. List models in `inferenceModels` if you want to pick them yourself.

**The app gets AWS's model list and you want a geographic profile.** With `inferenceModels` unset, a new session with no saved model began preferring a current model with a geographic profile, such as `eu.`, over one that has only `global.`. No setting is needed for that order.

**You want sessions to start on a `global.` model.** Put that model first in `inferenceModels`.

**You rely on the short names `opus` and `sonnet`.** The release pointed them at Opus 5.6 and Sonnet 5.6 for all providers and most gateways, but two Bedrock cases were exceptions. The names stayed on older models in Europe, Japan and Australia where AWS has the new ones only as `global.`, and on Bedrock Mantle while it lacks them. To decide what a name means, set `anthropicFamilyTier` on an `inferenceModels` entry.

**Your list already holds only older versions.** The move of `opus` and `sonnet` to the 5.6 models did not affect such a list.